**Questions and answers: replaying captured requests to test preserved thinking**

These answers apply to Claude API models with preserved thinking, such as Claude Fable 5.1, where a thinking block stays valid only if the `system` prompt, `tools` and messages before it are unchanged. The replay script is `drop_block_probe.py`.

**Will a replay trigger my application's tools again?**
No. The captured requests already contain those tool results.

**Can anything else execute?**
Yes. Server-side tools in the request, namely web search, code execution and MCP connectors, run once more on the API side if the model decides to call them.

**How do I prevent that without disturbing the test?**
Set `tool_choice` to `none`. The check does not compare that field, and with this value no tool of either kind can be called. The probe sets it automatically wherever a request declares tools.

**Could I strip the tools from the capture instead?**
That ruins the measurement. The set of tools is part of the compared history, so taking one out makes each request fail as `tool_set_changed`.

**How does an automated job learn the outcome?**
From the exit status. The probe returns 2 if one or more conversations broke, 1 if a conversation was inconclusive, and 0 if there was no break; these values do not rank severity. The request-diff script `prefix_diff.py` returns 1 for any mismatch or chain break.

**What should be kept from each replayed request?**
Store the conversation id and turn index, the count of replayed thinking blocks, all `input_transformations` entries (the response's list of dropped or mismatched blocks), the status and any 400 text, and the request id. Keep the unpublished `anthropic-thinking-prefix-mismatch` header as well when it is present.